**When a new Claude Code feature breaks behind a gateway allowlist**

A capability that fails on the very Claude Code release that brings it in can be the result of a gateway that forwards only the headers and fields it has already observed, stripping the new one. For an Anthropic-format upstream, the remedy is unmodified pass-through of all `anthropic-*` request headers and all request body fields instead of an allowlist. Upstreams that aren't Anthropic, for instance Google Cloud's Agent Platform or Amazon Bedrock, are the exception, since there it falls to the gateway to bridge the difference in schema.